**Worked Example: Matching a Project Review to Conviso MCP Server Tools**

Suppose an engineer wants to review a project kept in the Conviso Platform. The Conviso MCP Server, a plugin in the Claude marketplace, makes that platform available to MCP (Model Context Protocol) clients for both reading and writing. This review needs no changes to data, so the exercise is to match each topic to the tool names in the plugin's listing.

*The project.* Four listed tools concern projects directly: `get_projects`, `get_project`, `get_project_types` and `get_project_statuses`. Assets have `get_assets` and `get_asset`.

*Requirements.* Three names apply here. Besides `get_requirements` and `get_requirement`, the listing includes `get_project_requirements`.

*Related records.* Tickets map to `get_tickets` and `get_ticket`, applications to `get_applications` and `get_application`, and scans to `get_scan_histories`.

*Trends.* Two metrics tools are listed, `get_mttr_over_time` and `get_overall_risk_score_history`. The server also lists a date tool, `get_today_date`.

*Links.* The URL tools are `create_project_url` and `create_issue_url`, the two names in the tool list that begin with `create_` instead of `get_`.

Written as a shortlist for this review, one name per topic, the selection could be:

```
get_project
get_assets
get_project_requirements
get_tickets
get_applications
get_scan_histories
get_overall_risk_score_history
create_project_url
```

Had the engineer wanted to modify something afterward, the same plugin would still apply, since it also provides write access to Conviso Platform data.